**Telling apart failures when creating an environment**

A request to create an environment through the Claude API's beta `POST /v1/environments` endpoint can fail in two ways. It may hit one of the general HTTP errors shared by every method, or it may return a code particular to environment creation. Because two of those particular codes share status 400, the HTTP status alone does not separate them. The specific code sits in the response body, nested under `error` and then `details`, at the path `error.details.error_code`.